**I've got two long-running pieces in my Claude Managed Agents client, the tool runner and my stream follower. How do I make sure neither is left hanging at exit?**

Tie them together in TypeScript like this, where `runner` comes from `client.beta.sessions.events.toolRunner(...)`:

```typescript
async function runTools() {
  for await (const call of runner) if (call.isError) console.error(`${call.name} failed`);
}
const stop = new AbortController();
try {
  await Promise.all([runTools(), followSession(stop.signal).finally(() => runner.abort())]);
} finally {
  stop.abort();
}
```

`followSession` is the event loop you write, and it passes the signal to its requests so that `stop.abort()` can cancel them. In the other direction, the runner is aborted the moment `followSession` returns. That puts a requirement on your function: it has to keep reconnecting until the turn is really over, or a dropped stream will take tool execution down early.